Paying the 2x write price of the 1-hour duration is not the only way to carry a Claude API prompt cache across a pause. If the wait is well under an hour, an application can stay on the default duration and send a request that sets `max_tokens: 0` as a keep-alive. This approach can be the cheaper of the two, and the lower the model's cache-read price, the more the comparison favors it.